Owen presses `←` to send his Claude Code session to the background, but the screen doesn't switch right away. Claude is in the middle of running a tool, and he wonders if the keypress registered.

It did. When a tool is running as you press `←`, Claude Code waits up to about ten seconds for it to finish, then moves the session, and Claude continues the response in the background. Agent view, the research-preview list of background sessions, opens once the move happens. The wait is longer while a foreground subagent is running or a permission prompt needs your answer.

If Owen doesn't want to wait, pressing `←` again moves the session right away, though foreground subagents restart from the beginning if he does so while they're running. Should he see `Backgrounding cancelled`, he does what the message says and then presses `←` again.